When a custom tool throws an exception in the middle of a Claude Managed Agents session, the basic synchronous Python streaming loop stops there. A send that fails ends it too, and it cannot recover from a lost stream or a restarted process. Surviving these failures is the job of the async reference custom tool loop. For tool errors, it catches the exception and reports it to the session as an error result, using the developer's `call_tool` function:

```python
is_error = False
try:
    text = await call_tool(call.name, call.input)
except Exception as error:
    text, is_error = f"Tool failed: {error}", True
```